The founder of a small scheduling-software company handles product himself, and this week he has three things to write: a note that a vendor delay is blocking a release, an announcement of a new feature, and the monthly status for his leadership team. He wonders whether one tool covers all three. The stakeholder-update skill in Anthropic's Product Management plugin is meant for each of them. Its description names four uses: writing a weekly or monthly status for leadership, announcing a launch, escalating a risk or blocker, and translating the same progress into exec-brief, engineering-detail or customer-facing versions. The vendor delay is an escalation, the new feature is a launch, and the monthly note is a leadership status. He can run `/stakeholder-update` for each one, giving the update type and audience as arguments.